**What an MCP server can offer**

An MCP server can expose three kinds of things to the apps that connect to it. Tools let Claude take actions and fetch data. Resources are pieces of data, such as a document. Prompts are saved messages. A room booking server, for example, might have a `book_room` tool, a resource for each event agenda, and a prompt holding a team's weekly booking request. Claude Code and the Claude app support all three kinds, while an app that connects through the Claude API's MCP connector (beta) can currently use tools only.